Microsoft Foundry exposes the Claude API's Get Skill Version endpoint under the caller's Foundry resource host, `$ANTHROPIC_FOUNDRY_RESOURCE.services.ai.azure.com`, with `/anthropic` placed before the skills path. The request authenticates with an `api-key` header that holds `$ANTHROPIC_FOUNDRY_API_KEY`, and the example also sends `anthropic-version: 2026-10-21`. `$SKILL_ID` and `$VERSION` pick the skill and its version.

```bash
curl https://$ANTHROPIC_FOUNDRY_RESOURCE.services.ai.azure.com/anthropic/v1/skills/$SKILL_ID/versions/$VERSION \
    -H 'anthropic-version: 2026-10-21' \
    -H "api-key: $ANTHROPIC_FOUNDRY_API_KEY"
```